An install step that needs an API key or token in a Claude Code cloud environment's setup script takes two changes. First, save the credential as a network secret for the host being called. Second, write `with-network-secrets` in front of the command.

```bash
with-network-secrets npm install -g @example/cli --registry https://npm.example.com
```

The secret is applied to HTTPS requests to that host if the command honors `HTTPS_PROXY`, which `npm` and `curl` both do. Some hosts are excluded, for example `registry.npmjs.org`. Access is broad: the command and its child programs, such as package install scripts, can use every network secret the environment holds, plus the session's GitHub access.